**I want to build a file-editing agent using only pieces that count under both ZDR and HIPAA readiness. What can go in it?**

These Claude API features are eligible for zero data retention (both Legacy ZDR and Enterprise Frontier Safeguards ZDR, which is in beta) and for HIPAA readiness:

- Standard Messages API calls to `/v1/messages`
- The 1M token context window
- Fine-grained tool streaming
- The `bash` tool
- The `text_editor` tool
- The `memory` tool

The `bash` and `text_editor` tools run in your environment, and `memory` uses client-side storage. Leave out `code_execution` and message threads, which qualify for neither arrangement. Model choice also matters: Covered Models require 30-day retention unless your organization qualifies to use them with zero data retention.